A required-restart window served under `bootstrap` was no longer read once a third-party (3P) Claude Desktop deployment reached v1.46388.1, released 2026-09-04. The breaking change retired `bootstrap.relaunchEnforcementHours` and had no overlap in either direction, because versions before it ignore the replacement path. Flat-format and device-management configurations kept the same key name. In served configuration, the value had to move to this path:

```
lifecycle.relaunchEnforcementHours
```